One second, or ten at most, is how long a product positioned as search has to respond, according to Kay Zhu, and he considered ten seconds too short for a system to do meaningful work. Zhu is co-founder and CTO of a company that launched out of stealth as AI search in mid-2024 and later added parallel search and asynchronous deep research, where the finished analysis arrived by email after several minutes of running. That company is Genspark, the subject of an Anthropic customer story.